**Reading Claude Tag's reply when it won't take a task**

The message that Claude posts in the Slack thread tells the requester what to do next. If Claude Tag declines because the task would exceed the allowed spending, the fix is a request to an Owner of the Claude organization, who can raise the spend limit or add to the usage balance. If the reply instead names a short wait, a higher spend limit makes no difference. That second kind of pause comes from Claude Tag's separate throughput limit.